Marcus builds a Claude Code plugin on his Windows desktop, where it loads cleanly. His teammates on macOS and Linux say the deploy command never appears, although the file sits inside the plugin folder. Their error reads:

```text
commands path escapes plugin directory: ./commands\deploy.md — its path contains a backslash, which is not resolved reliably on this platform
```

On macOS and Linux, Claude Code rejects a plugin component path with a backslash anywhere in it, even when the path stays inside the plugin. A plugin that uses Windows-style separators therefore loads on Windows and triggers the rejection on the other platforms. Claude Code drops the offending path and loads the rest of the plugin.

Marcus doesn't need to move any files. He rewrites the declared path with forward slashes:

```text
./commands/deploy.md
```